**We have an MCP tool that returns pictures. I figured any image format would go through to Claude from a TypeScript client. Does it?**

Only four types do: `image/jpeg`, `image/png`, `image/gif` and `image/webp`, which are the ones the Messages API accepts. The TypeScript client in the Model Context Protocol (MCP) "Build an MCP client" tutorial (TypeScript MCP SDK 2.0.0 or higher) keeps them in a set named `SUPPORTED_IMAGE_TYPES` and checks the MCP block's `mimeType` before converting it into a base64 image block:

```typescript
type ImageMediaType = Anthropic.Base64ImageSource["media_type"];

if (block.type === "image" && SUPPORTED_IMAGE_TYPES.has(block.mimeType)) {
  content.push({
    type: "image",
    source: {
      type: "base64",
      media_type: block.mimeType as ImageMediaType,
      data: block.data,
    },
  });
}
```

MCP's `mimeType` becomes `source.media_type`, and `data` moves into `source.data`. An image of any other type is replaced with a text placeholder.